The `cease-desist` skill in Anthropic's ip-legal plugin (claude-for-legal repository) specifies what a cease-and-desist letter should state in the part called "the right", and the details depend on the kind of right asserted. For a trademark, the letter gives the registration number, class, first-use date and registration status. For a copyright, it gives the registration number, title, year and a description of the work. For common-law rights, it gives the first-use date, geographic scope and evidence of acquired distinctiveness.